At the end of a tight month, a plumbing contractor needs three answers: which clients have not paid him, which of his own bills are about to fall due, and which jobs bring in the most money.

The "[Retiring] Intuit QuickBooks" connector for Claude covers all three, per its listing. A/R aging (accounts receivable, the money owed to the business) shows who owes him. A/P aging (accounts payable, the money the business owes) shows which bills are coming due. For the revenue question, the connector breaks down sales by customer or by product to find what is driving revenue.

Because this connector will stop working in January 2027, the contractor should connect "Intuit QuickBooks" to keep using QuickBooks in Claude afterward.